Twenty-three tools appear on one Claude marketplace page devoted to managing images, videos and files in Cloudinary. The list opens with `upload-asset` and closes with `transform-asset`. Taken together, the 23 names span asset upload and editing, listing and search, folders, asset relations, archives and backups, usage details, and transformations. All of them belong to the Cloudinary Asset Management MCP Server.